**Who can set up prompt checking with inference hooks? Which account type and role?**

You need an Enterprise organization and one of two roles. Anthropic announced inference hooks on August 5, 2026 as a beta for Enterprise organizations, and setting them up requires the Owner or Primary Owner role. Inference hooks are the feature that lets your organization's AI security server allow or deny each governed prompt before it reaches Claude, across claude.ai, Cowork, and Claude Code. If a security engineer on your team holds neither role, an Owner or the Primary Owner has to do the setup.